PandaDoc appears in the Claude Marketplace as a connector, meaning an integration that a user adds to Claude so that Claude can work with an outside service. Its listing sums it up as "Create, send, sign and track documents." With it, a user can create a document, send it out for signature and follow its progress, all from inside a Claude conversation.